**Q: We put Claude Desktop's built-in tools in `deniedMcpServers`, but Claude still uses them in the Code tab. What did we get wrong?**

That key can't do this job. The tools that Claude Desktop adds to Code tab sessions can't be blocked with `deniedMcpServers`, and `allowedMcpServers` can't block them either. Permission deny rules can. Desktop provides these tools through MCP servers, so an administrator lists those servers under `permissions.deny` in the managed settings that reach the session. A shortened example covering two of the servers:

```json
{
  "permissions": {
    "deny": ["mcp__terminal", "mcp__scheduled-tasks"]
  }
}
```

Each Desktop server that you want to take away from Claude needs a matching rule. On a machine that has no managed settings yet, set `parentSettingsBehavior` to `"merge"` as well.